`domain` is the string field of a `BetaOrganizationTunnel` object that holds the hostname Anthropic assigned to an MCP tunnel, for example `a1b2c3d4.tunnel.anthropic.com`. The value governs routing: an MCP server URL whose host is a subdomain of `domain` is routed through that tunnel. The object appears in the response of Archive Tunnel, a beta endpoint of the Claude Admin API that is deprecated in favor of `/v1/tunnels` on the Claude API.